A `clear_tool_uses_20250919` edit customizes tool result clearing in the Claude API's beta context editing feature. In it, `trigger` is the threshold that starts clearing once exceeded, `keep` is how many tool uses remain afterward, and the optional `clear_at_least` is the minimum number of tokens to clear. These Python SDK arguments to `client.beta.messages.create` also exempt `web_search`:

```python
betas=["context-management-2025-06-27"],
context_management={
    "edits": [
        {
            "type": "clear_tool_uses_20250919",
            "trigger": {"type": "input_tokens", "value": 30000},
            "keep": {"type": "tool_uses", "value": 3},
            "clear_at_least": {"type": "input_tokens", "value": 5000},
            "exclude_tools": ["web_search"],
        }
    ]
},
```